A retired teacher who subscribes to Claude Pro through an app read a short Anthropic help article about changed terms, printed it, and filed it as his copy of the agreement. When his daughter asked what exactly it said about managing his subscription, he found only one general sentence.

What he printed is a summary. Anthropic's support article "Consumer Terms of Service Updates," covering the changes that took effect on May 1, 2024, describes them only at a high level: the update clarified how to pay for and manage a subscription to consumer services such as Claude Pro if it was purchased via an app. The complete terms are in the updated Consumer Terms of Service document itself, and Anthropic encourages users to read it in full. To answer his daughter's question, he should open that document and read the whole text rather than rely on the article.